**Adam Ward's Claude-generated briefing for Anthropic sales reps only covers events and webinars, correct?**

No, that describes only the starting point. Ward began the weekly briefing, built with Claude Code, on the marketing team's single source of truth for events and webinars because he wanted to keep it simple. Over time he worked with other teams across Anthropic marketing to enrich the data. As of his August 24, 2026 article, the briefing included new content such as blog articles, ebooks, customer stories, and webinars, and even events from Anthropic's partner ecosystem.